Olumide's internal API gateway downloads Anthropic's public keys on every single request from a Claude Code session, and the extra round trip bothers him. He also wonders whether he should be sending an API key with that download.

For Claude Code self-hosted environments (public beta, Team and Enterprise plans), Anthropic publishes the keys that verify session tokens, the JWTs in `CLAUDE_CODE_SESSION_ACCESS_TOKEN`, at this address:

```text
https://api.anthropic.com/v1/code/.well-known/jwks.json
```

The endpoint is public and unauthenticated, so the gateway needs no credential to fetch it. Its response is a standard JSON Web Key Set (JWKS). It also sets `Cache-Control: public, max-age=300`, which means Olumide can safely cache the key set and refetch it every five minutes. His cache needs one exception: when a token names a key ID (`kid`) missing from the cached set, the gateway should refetch once before rejecting the token.